**Q: Interceptors in the Anthropic Java SDK client: supported or not? Which version?**

They are supported. The Anthropic Java SDK added interceptors support to its client in version 2.36.0, released on 2026-06-04, so any earlier version lacks it. Later releases mention specific interceptors. Version 2.43.0 (2026-06-18) tagged the refusal-fallback interceptor when it introduced `x-stainless-helper` telemetry. Version 3.27.0 (2026-12-22) added `BetaAutoResumeInterceptor`, which resumes a turn that stops early. For the general interceptor capability, set your dependency to 2.36.0 or higher.